An IT admin at a university, Tomás, spends his mornings repeating the same manual security steps and then jumping between several tools to carry out a response. He wonders whether an AI security product is meant only for dedicated analysts or for someone in his role too.

The users of CrowdStrike Charlotte AI, CrowdStrike's Claude-powered agentic security analyst, include IT admins alongside threat hunters and SOC (security operations center) teams. Two of its jobs match his complaints. It enables teams to automate workflows across the security lifecycle, which addresses the repeated steps. It also orchestrates response actions across a team's security stack, meaning the set of security tools in use, which addresses the switching between tools.